`PreToolUse`, `PostToolUse` and `Stop` are hook event types that the author of a Claude Code plugin can build hooks for. Guidance on these three, and on 6 other event types, is gathered in a single skill devoted to hook development. That skill ships in plugin-dev, the Plugin Developer Toolkit, where a question such as "how do I create a PreToolUse hook?" loads it automatically.